**Q: My understanding is that LinkedIn Hiring Pro won't publish anything until I sign off on it. Correct?**

That is correct. LinkedIn Hiring Pro, a plugin in the Claude marketplace that lets eligible LinkedIn members post one free job from Claude, puts an approval step between drafting and publishing. Once Claude has drafted the job description, LinkedIn opens an interactive review. That review shows the complete job together with the applicable Jobs Terms, the LinkedIn terms that apply to the posting. Nothing is posted until you select "Agree and post." If you never select it, the job stays unposted, even though Claude has finished the draft.